**I was given the Claude Ship Admin permission, so I figure I can set up PR Steward entirely on my own. Right?**

Not entirely. The Claude Ship Admin permission is enough to set up PR Steward, Claude's feature that pushes fixes to pull requests, but a few pieces still need an Owner of your Claude organization.

Before you begin, have an Owner add usage credits and switch on the GitHub connector. While setup is under way, go back to that Owner for two more things: setting the monthly spend limit, and picking a build environment if PR Steward needs one. It helps to line up an Owner in advance so these steps don't stall you.